Generic tool names can conflict with those of other servers, which is why an MCP tool needs a specific name. The name should also express an action, opening with a verb: get, list, search and create are the examples offered, and `get_channel_info` shows the pattern. Both recommendations appear among the tool naming rules of `mcp_best_practices.md`, the reference that Anthropic includes with the mcp-builder skill in its anthropics/skills repository.